**The `console` exporter and the Claude Agent SDK**

The OpenTelemetry `console` exporter writes telemetry to standard output. The Claude Agent SDK uses standard output as its message channel, so do not set `console` as an exporter value when running through the SDK. Give `OTEL_METRICS_EXPORTER`, `OTEL_LOGS_EXPORTER`, and `OTEL_TRACES_EXPORTER` the value `otlp` instead. For local inspection, point `OTEL_EXPORTER_OTLP_ENDPOINT` at a local OpenTelemetry Collector.